TikTok Ads is the native connected path in the ad-manager skill of Anthropic's Small Business plugin, and it is reached through the TikTok MCP. From it Claude pulls spend, impressions, clicks, results and cost per result, at the campaign, ad group and ad level. The same skill lists Canva as available, with a different job: generating creative assets from a written brief.